**I keep telling Claude the same things every week about how our status report should look. Is it worth making a custom skill for that?**

Yes, that is close to the ideal case. A custom skill, a folder with a `SKILL.md` file of instructions that Claude loads when a task matches its description, earns its keep when Claude does a task for you again and again and you want the result done the same way each time. A good signal is that you catch yourself giving Claude the same corrections. A report format your team uses fits that pattern, and so do a review checklist, a procedure with several steps, and any work that only comes out right when Claude has a particular reference file or script to use.